A scheduling-app developer writes his first tool class in Ruby. He finds no place to type the tool's name, and he can't see where extra settings such as caching belong, so he considers building the definition as a plain hash.

A subclass of `Anthropic::BaseTool` in the Anthropic Ruby SDK covers the whole tool definition. `doc` declares the `description`, `input_schema` declares the `input_schema`, and the `name` is derived from the class name, so `FindFreeSlots` becomes `find_free_slots`. Every other property is declared with `tool_options`, including `strict`, `cache_control`, `defer_loading`, `allowed_callers`, `eager_input_streaming` and `input_examples`.

```ruby
class Calculator < Anthropic::BaseTool
  doc "i am a calculator and i am good at math"
  input_schema CalculatorInput
  tool_options strict: true

  def call(expr)
    expr.lhs.public_send(expr.operator, expr.rhs)
  end
end
```

`CalculatorInput` is the class that describes this tool's input.